**How do I authenticate to Claude Models on Google Cloud (Anthropic managed) from my laptop, and then in production?**

The SDK clients for this platform, which are in beta, obtain a Google access token from Application Default Credentials, Google's mechanism for finding credentials in the environment. The source of that token depends on where the code runs. On a laptop, sign in once:

```
gcloud auth application-default login
```

When the code runs on Google Cloud, the attached service account supplies the token. If you have a key file, point `GOOGLE_APPLICATION_CREDENTIALS` at it. Two further options go through Application Default Credentials as well: Google's Workload Identity Federation and service account impersonation. With the project and workspace ID set in the environment, the Python client needs no credential argument:

```python
from anthropic import AnthropicGoogleCloud

client = AnthropicGoogleCloud()
```